**Before I write an image-cropping tool for Claude Sonnet 5.5 from scratch, does an example already exist?**

Yes. The Claude cookbook has a crop tool recipe that includes a working tool definition:

https://platform.claude.com/cookbook/multimodal-crop-tool

It's a good starting point if your inputs are dense charts or technical drawings, which Claude Sonnet 5.5 reads markedly more accurately when it has a way to crop, zoom, or run code on the image. Match the effort setting (how much the model thinks) to the input. Charts benefit from such tools at any effort level, while technical drawings benefit only from `high` up, most of all at `xhigh` and `max`.